**Q: Our service needs a database and several env vars, and Claude Code works out how to start it from scratch every time. Can it save the steps for good?**

Run `/run-skill-generator`, one of Claude Code's bundled skills. It gets your app running from a clean environment and captures what worked: the install commands, the env vars and the launch script. It commits the result as a per-project skill at this path:

```text
.claude/skills/run-<name>/
```

From then on, the `/run` skill (launch and drive the app), the `/verify` skill (confirm a change against the running app) and any other agent in the repo follow the recorded recipe instead of rediscovering it. Run the generator once per project, and run it again if your build or launch process changes.